**Questions and answers on metadata in a Claude Code `plugin.json`**

The answers below draw on the manifest reference of the plugin-structure skill, found in the plugin-dev plugin of anthropics/claude-plugins-official. A manifest is the `plugin.json` file that describes a plugin to Claude Code.

**How are `author` and `repository` written in the reference's complete sample?**
Both are objects. The values are placeholders for a made-up plugin:

```json
{
  "author": {
    "name": "DevOps Team",
    "email": "devops@company.com",
    "url": "https://company.com/devops"
  },
  "repository": {
    "type": "git",
    "url": "https://github.com/company/devops-plugin.git"
  }
}
```

The `author` object has three keys (`name`, `email`, `url`) and the `repository` object has two (`type`, `url`).

**Why supply contact details and a documentation link?**
According to the reference, contact information enables user support, and linking to documentation lowers the support burden.

**What does it advise about version, description and license?**
A version should always be present, because it tracks changes and updates. The description should be clear enough for users to grasp the plugin's purpose. The license should suit the project's goals.

**Is metadata finished once it is written?**
No. The reference lists five maintenance habits. Raise the version when the plugin changes, following semantic versioning (MAJOR.MINOR.PATCH). Refresh the keywords as functionality is added. Keep the description in line with actual capabilities. Maintain a changelog of version history. Update repository links, such as the `url` inside `repository` above, so that they remain current.